File transfers to connectors get an extra check in Claude Code's auto mode, the permission mode where a classifier model reviews actions in your place. The first transfer from your computer to each connector shows you a permission prompt. Google Drive, Gmail, and Microsoft 365 are the exceptions to this check. For every other connector, neither a matching allow rule nor an approval from the classifier removes that first prompt.